Live audio chunks, video frames, transcripts, and notices of who joined, who left and who is speaking reach a Zoom bot only at the last of four steps. To get there, the bot first fetches meeting details with `GET /meetings/{meetingId}`, then waits until the `meeting.rtms_started` webhook arrives, and then opens the RTMS WebSocket and subscribes to media types including audio, video, transcript and chat. This four-step sequence is the runtime flow of Pattern 4, REST API + RTMS, in the partner-built Zoom plugin in anthropics/knowledge-work-plugins.